**Q: I looked up a new hire with `/v1/organizations/spend_limits/effective` on our Claude apps gateway, and the name and email are both null. Is the directory sync broken?**

There is no directory sync to break, because the Claude apps gateway has no user directory. It learns a person's display name and email from that user's own session JWT, the token for their signed-in session, and records the last values it saw. So `actor.name` and `actor.email_address` stay `null` until the principal (the developer the row describes) sends their first inference request through the gateway. Until your new hire does that, identify the row by `user_id`, which holds the OpenID Connect (OIDC) `sub`, the stable user ID assigned by your identity provider.